Leading AI labs, major hedge funds, and US federal agencies are among the customers of a cybersecurity platform that defends them with fleets of AI agents. The agents work autonomously to detect threats aimed at these organizations, investigate them, and dismantle them. Anthropic's July 2026 startup profile identifies the platform as Outtake, which dates from 2023 and is led by its founder, CEO Alex Dhillon, a former member of Palantir's moonshot team.